**We have a monorepo and the billing service wants its own approval rules. Do we have to cram everything into the root Claude Approvals file?**

No. Any directory can carry its own rules alongside the root policy file. Add a `.claude/approvals.yml` inside that directory, for instance `services/billing/.claude/approvals.yml`.

Two things are worth knowing when you write it. First, `paths` patterns are relative to that directory. In the billing file, this matches the files under `services/billing/api/`:

```yaml
    paths: ["api/**"]
```

Second, `locals`, the named values a policy file defines for reuse, reach downward. The billing policy file can use the locals from the policy files above it, so shared values defined at the root don't have to be repeated.